**Review of a cleanup proposal: "we'll delete the session afterward"**

*Proposal under review.* An agent on our self-hosted Claude Managed Agents server ran a command whose output printed a database password. Risk detection, the feature that has Claude Haiku 5.5 review sessions daily, has already checked that session. The author suggests deleting the session and closing the ticket.

**Comment 1: the password has already traveled.** A check sends the content of every session it reviews to the inference provider. A credential that appears in a tool result is part of that content, so it went along with the rest.

**Comment 2: deletion leaves the review in place.** Reviews live in our database, and they stay there after the session is deleted. The ticket shouldn't claim that all records tied to the session are gone.

**Comment 3: silence from the check would not have cleared us.** The author writes that no other sessions were flagged, so nothing similar happened elsewhere. That doesn't follow. Checks cover new or changed sessions and skip very large ones. Claude Haiku 5.5 can overlook risky behavior as well, just as it can flag a session by mistake.

**Comment 4: add the controls that work alongside review.** Risk detection can be combined with three others, and each bears on this case:

- Credential vaults keep credentials out of the agent's prompt and its sandbox.
- Permission policies make a decision on each tool call before the call runs.
- The egress gateway limits which hosts sandboxes are able to reach.

*Requested changes.* Record that the password was sent to the inference provider, state that the review persists, and propose how vaults, policies, and the gateway should apply to this agent.